**Q: My RevenueCat products are ready, but I still need a paywall that looks like the rest of my app. Does the Claude Code plugin do anything on the design side?**

For that, the RevenueCat plugin for Claude Code has the Paywall Builder agent. It creates styled paywalls that are integrated with your app's design system.

Paywall Builder is one of three specialized agents in the plugin, all intended for more involved tasks. Project Bootstrap automates full project setup from scratch, and Troubleshooting diagnoses subscription and purchase issues. The plugin as a whole lets you manage your RevenueCat in-app purchase backend directly from Claude Code, and it supports iOS, Android, and Web platforms.